The Claude SDKs can start a Claude Managed Agents session, and so can the `ant` CLI. A session is what runs an agent, so this gives two ways to run an agent that was created from the command line:

```bash
ant apply agents/summarizer.md
```

After this command (`ant` CLI version 1.30.0 or later) creates the agent from its Markdown file, a developer can stay in the shell and start the session with `ant`, or start it from application code through an SDK.